**Letting Claude use a Google Cloud service account**

A Google Cloud service account's JSON key file can be stored in a Claude Tag bundle so that Claude makes calls with it without seeing the secret. The file's text goes in `key`, sent as a JSON string. A `scope` accompanies it, and `subject` may be added but is optional. These fields go inside `auth` in the add-credential request of the Claude Tag API, a beta for Claude Enterprise plan organizations, with `auth.type` set to `gcp_service_account_key`.